A photo of a whiteboard and a typed question about it can both be given to this legacy Haiku model, because images and text are accepted as input. The answer will be text only, capped at 64K tokens on the synchronous Messages API. That profile describes Claude Haiku 4.5. To look up its limits and capabilities programmatically, the tool to reach for is the Models API.